Before Claude can digitize a recipe card, it needs the card itself, for example as a JPEG photo. There are two ways to get the image into the chat. One is to drag the file and drop it onto the chat box area. The other is to browse for it by clicking the (+) button, which sits in the chat bar. Either route gives Claude the recipe to read.